**Q: I've been a biostatistician for years. I assume the clinical-trial-protocol skill in anthropics/healthcare always imputes missing covariates. Is that how it works?**

Not always. Anthropic's clinical-trial-protocol skill gives two options for missing covariates in a trial's statistical plan: complete-case analysis if few are missing, or multiple imputation otherwise.

Dropouts get their own analysis. The plan compares time to discontinuation using Kaplan-Meier estimates and a log-rank test, tabulates the reasons for leaving, and assesses whether differential dropout suggests informative missingness.

Reporting describes the patterns of missingness, gives the n (%) missing, lists reasons by study arm, presents the sensitivity analysis results, and states the impact on conclusions. This guidance sits in protocol Section 9.4.10, Missing Data Handling.